# How to give a CI/CD role workspace provisioning rights on Claude Platform on AWS

A workspace on Claude Platform on AWS can be created, updated or archived in three ways: through the Admin API, in the AWS Console, or in the Claude Console if you have the Admin role. For a CI/CD pipeline that manages workspaces, grant its role the workspace actions through AWS IAM.

**Step 1. Write the policy.** Five actions cover creating and managing workspaces:

```json
{
  "Version": "2012-10-17",
  "Statement": [
    {
      "Effect": "Allow",
      "Action": [
        "aws-external-anthropic:CreateWorkspace",
        "aws-external-anthropic:GetWorkspace",
        "aws-external-anthropic:ListWorkspaces",
        "aws-external-anthropic:UpdateWorkspace",
        "aws-external-anthropic:ArchiveWorkspace"
      ],
      "Resource": "*"
    }
  ]
}
```

**Step 2. Leave `Resource` as `"*"`.** Narrowing the statement to a workspace ARN may look safer, but it does not work for two of these actions. `CreateWorkspace` and `ListWorkspaces` are account-scoped, meaning that they operate on the account and not on one workspace. Putting a workspace ARN on them has no effect, so the wildcard resource is the way to grant them.

**Step 3. Confirm that inference is absent.** The action list omits `CreateInference`, `CreateBatchInference` and `CountTokens`. The policy therefore lets the pipeline manage workspaces without granting any inference permission.

**Step 4. Attach the policy to the CI/CD role.** If that role authenticates with an API key instead of AWS SigV4, it also needs an `Allow` for `aws-external-anthropic:CallWithBearerToken` on `Resource: "*"`.